**Before I run a delete on a finished Claude project, is there anything I should save first? It lives in the new projects experience, and I plan to use the Compliance API.**

Yes, export everything you need to keep before you send the delete. On December 11, 2026, Anthropic's Compliance API gained the ability to delete projects in the new projects experience, as well as their files. The deletion reaches past the project itself: the project's remote sessions are deleted along with it. Chats that continue in those remote sessions can be affected as a result. The safe order is to export first and delete second.